A work item's `secret`, capitalized as `Secret` in C# and Go, is a credential tied to one session in self-hosted Claude Managed Agents (beta), and it comes with strict handling rules. Pass it only into the sandbox that serves that session. Keep it out of images, and keep it out of shared volumes. Never log it. The worker uses this value in place of the environment service key, and access to memory stores requires it.